An account executive at a software vendor is seeing a prospect's finance team on Thursday and wants a briefing on the company. He has never used banking jargon for such documents and isn't sure what to ask for.

He doesn't need special wording. The tear-sheet skill in the S&P Global plugin, in Anthropic's anthropics/financial-services GitHub repository, is meant to trigger on sales/BD (business development) meeting prep documents, which is what he needs. Its description also lists requests for a tear sheet, company one-pager, company profile, fact sheet, company snapshot or company overview document, especially when a specific company name or ticker is mentioned. Equity research summaries, M&A company profiles, corporate development target profiles and any concise single-company financial summary are covered too.

A request such as "company snapshot for my sales meeting," followed by the prospect's name or ticker, matches several of those triggers at once.